**Decision guide: may this statement go into the listing?**

The catalog-listings skill, part of the merchant agent in Anthropic's `anthropics/commerce-agents` repository, gives Claude rules about where listing facts come from. The cases below sort a candidate statement by its origin. "Operator" means the staff member talking to the agent.

**It is already in the listing record, or the operator said it in this conversation.** The value may be used as an attribute. This includes a value found elsewhere in the record, such as a size stated in the description.

**It comes from a spec sheet or note the operator pasted.** Its facts go into the listing, written in the brand voice. Whatever fields the material leaves uncovered are listed as open questions in that same reply.

**It is only probable for this kind of product.** The skill treats such a value as a fabrication. Claude is to leave the field blank or ask about it, one line per open field, and to propose the remaining fix without waiting.

**It comes from a customer review.** Review snippets count as evidence about the item. A line of praise, however, stays a review line and is not converted into a claim in the description.

**The record contradicts it.** A scarcity tag on a listing with ample stock and a discount that is not running are the skill's examples. Such a buyer-facing statement is not staged, even when the operator asks for it by name. The reply gives the figure that contradicts it and offers wording the record supports.

**It refers to a photo that has not been taken.** An image callout is written as a description of the shot to add and what it should show. The listing text must not read as though the photo exists.